**One code path or two for client-only and mixed tool turns?**

*I've written handling for turns where Claude calls both a server tool like web fetch and my own tools. Now I'm about to add a second branch for turns that use only my tools. Necessary?*

You can skip that branch. On the Claude API, a turn containing only client `tool_use` blocks (calls your code executes) continues along the same path as a mixed one. In both, you check for `stop_reason` `tool_use`, produce a `tool_result` for each client `tool_use` block, append the assistant content and a user message holding those results, and send the request with the same `tools`. If a server call run by Anthropic was deferred, it executes on that request.